**Matching the two Auto mode reviews to their announcement names**

Two reviewers can look at Claude's actions in Claude Desktop's Auto mode: the model provider, and a safety check built into Claude Code that steps in when the provider doesn't review. The built-in one ends on February 16, 2027. Announcements about that change call the provider's review "server-side checks" and call the built-in safety check "client-side checks".